A lecturer, Annelise, is preparing a class on contracts that give the right, but not the obligation, to buy or sell a crypto asset. She would like real market data for her examples and asks which tools Claude could have for it.

Those contracts are options, and the CoinDesk Data & Indices Connector for Claude has six options tools:

```
fetch_options_instruments
fetch_options_tick
fetch_options_ohlcv
fetch_options_oi_tick
fetch_options_oi_ohlcv
fetch_options_orderbook
```

Each name starts with `fetch_options_`. Annelise should note how this group differs from the connector's nine futures tools: the marketplace listing names no options tool ending in `trades` and none containing `fr`, although the futures group has both. The listing describes the connector as providing real-time and historical digital asset market data, with options data among it. She adds it from the CoinDesk marketplace page using Add to Claude.